To give a business owner the last word on campaign wording, every drafted caption and email is shown directly under its calendar row, and the owner names the date and the change for anything that needs rewriting. Revisions continue until approval. Captions cover Instagram, Facebook, X and LinkedIn rows, while email rows get complete emails. This is Stage 4 and its Checkpoint 3 in the canva-creator skill from Anthropic's small-business plugin.